Ownership, in the Claude Platform Plugins API check for a stored upload, must be shown before you go on with a plugin or version. When you turn to `release_notes` to identify your upload and it is `null`, or when any other reason keeps you from telling, treat the plugin or version as not yours. After Create a version, that means sending the upload again. After Create a plugin, it means following the general guidance for `plugin_name_taken`.